Rate numbers are kept out of two places in the Claude for Manufacturing plugin. One is the readable view on the private rates page, where a reader sees a state for every rate but no figure. The other is the plant setup file: a rate value never belongs in it, and the `plant_setup.py render` command refuses a value found there. What the setup file does hold about rates is a state per rate, written on the lines under `### Commercial rates`.